**Setting up a Cowork job so it finishes without me: what does Anthropic's nonprofit webinar teach?**

Three things, all part of preparing a job that Cowork can finish on its own. Anthropic's on-demand webinar "Cowork for Nonprofits" teaches which files to give Cowork, how to describe the deliverable, and how to check its work. The first two correspond to Anthropic's description of Cowork as Claude you can hand off work to: you point it at the source material and describe what you need, and it returns a finished output. The third concerns reviewing what Cowork produces. Checking the work is taught as part of the handoff, alongside choosing the files and writing the description.